A freelancer maintains the same menu-translation script for three restaurant groups, each with its own Claude API organization and its own terms for how long data is kept. She wants to know which clients can move to Claude Opus 5.6 right away.

Claude Opus 5.6 requires 30-day data retention unless an organization is eligible for zero data retention (ZDR) with it, and the answer depends on the arrangement:

- **Standard data retention:** nothing changes for this client.
- **Enterprise Frontier Safeguards ZDR:** the client can use Claude Opus 5.6 under that arrangement.
- **Legacy ZDR**, meaning any other ZDR arrangement: eligibility must be checked before traffic moves. Not every organization can use the model this way, and some need approval or must accept terms first.

Only the client in the third group has a check to finish before she changes the model ID.